Template structure is what the Claude for Manufacturing plugin wants from a nonconformance report (NCR), 8D, trade memo or RFQ package, and those files feed Step 9 of setup. A quote or estimate feeds Step 9 and also Step 10, yielding its layout and any stated labor, burden and margin. Step 8 receives clause lists, T&Cs and approved supplier lists, and it shares quality manuals and certificates with Step 7, which are mined for standards and revisions, certificate expiry and processes. This mapping is part of bulk document intake in the `onboarding` skill.